**When the prompt box sits in the middle of the window**

A teammate told Luis to save his project setup for reuse, but his screen looks different from hers. His prompt box is centered in the window, and he can't find the option she described.

In the Code tab of Claude Desktop, a centered prompt box puts saved environments (entries recording where Claude Code runs) and **New environment** in the **Environments** submenu of the folder menu. The folder menu is the first control under the box. If Luis hasn't started a session yet, he starts one in any folder first so the submenu appears.

To create the environment, he opens the folder menu. For a local or SSH environment, if **Open a folder** is shown, he selects it, chooses his project folder, and opens the folder menu again. Then he selects **New environment** in the **Environments** submenu.